Turn 8 of a film-subtitling session fails with a 400 on Claude Fable 5.1, although turn 8 only appended a message. The logs show that turn 7 went to Claude Haiku 5.5, rewrote an early style instruction, and succeeded.

Turn 7 is the culprit. Claude Haiku 5.5 does not read Claude Fable thinking, so preserved thinking's model check dropped those blocks as `model_binding_mismatch` before the prefix check could compare the earlier history. That cover lasts one request. On the next Claude Fable 5.1 turn the blocks are readable again, and the rewrite appears as an ordinary prefix break.

How it appears depends on `prefix_mismatch_behavior` in the Claude API request: a 400 in `"error"` mode, or a `prefix_binding_mismatch` drop in `"drop_block"` mode. The developer should look back at the downgraded turn and stop it from altering earlier content.